**The `finding` key**

`finding` is an optional key in a schema entry for clinical-note-extract, the clinical note extraction skill in Anthropic's anthropics/healthcare repository. It is set to `true` when assertion context matters for the variable, as with a symptom, condition or exposure. The flag tells the worker, the subagent that extracts values from a note, to classify `presence` (present, absent or possible), `temporality` (current, historical or hypothetical) and `experiencer` (patient, family_member or other) according to `references/assertion-classes.md`.

```json
"home_oxygen": { "desc": "is the patient on home O2", "finding": true }
```